`Screen reader mode is off: project settings can't turn it on` is a Claude Code startup line. It means the project asked for screen reader mode, the plain linear-text interface, and nothing else turns the mode on. There are three ways to enable it: start Claude Code with `--ax-screen-reader`, set `CLAUDE_AX_SCREEN_READER` to `1` in the shell, or add `"axScreenReader": true` to the user settings file and restart Claude Code. After that, the mode's confirmation line shows at startup instead.